**The newcomer path in the video-sdk/windows skill**

The `video-sdk/windows` skill in the partner-built Zoom plugin for Claude recommends four guides, read in order, for people new to the Zoom Video SDK for Windows:

1. **SDK Architecture Pattern**, a universal 3-step pattern for any feature.
2. **Session Join Pattern**, with complete working code to join a session.
3. **Windows Message Loop**, marked critical, which fixes callbacks that do not fire.
4. **Video Rendering**, which displays video with the Canvas API.